**`Native CLI binary for <platform>-<arch> not found`**

`Native CLI binary for <platform>-<arch> not found` is a TypeScript Claude Agent SDK message meaning that the bundled platform package is missing. The most frequent cause is an install that skipped optional dependencies. Either reinstall `@anthropic-ai/claude-agent-sdk` without skipping optional dependencies, or point the `pathToClaudeCodeExecutable` option at a native install of Claude Code. One exception applies: inside a single-file executable built with `bun build --compile`, the identical message has a different cause and needs a different fix.